**A planning conversation: measuring a prompt change**

Two engineers at a Claude Console organization are about to ship a reworked prompt.

**Ines:** How will we know whether the new prompt helped? All we log is the token count on each response.

**Tobias:** Usage reports give us precise counts and patterns across the organization, so we wouldn't depend on response token counting alone. Measuring whether a system change improved the product is one of the uses of the Usage and Cost API, along with alerting.

**Ines:** Anything for our rate limits?

**Tobias:** Yes. The data helps with optimizing prompt caching or particular prompts so that we use our allocated capacity efficiently. Finance could also reconcile internal records against Anthropic billing, and we could analyze more deeply than the Console allows.

**Ines:** Then I'll start coding against it.

**Tobias:** It's a legacy API. New work belongs on the Usage and Cost Analytics API, which is in beta and gives more ways to group and filter. Our older export can be migrated there too.

**Ines:** Do we need to write code at all?

**Tobias:** Perhaps not. Seven partners have ready-to-use integrations with dashboards, alerting and analytics. Datadog does LLM Observability with automatic tracing and monitoring, Grafana Cloud's is agentless with dashboards and alerts out of the box, and Honeycomb queries and visualizes through OpenTelemetry.

**Ines:** And for finance?

**Tobias:** CloudZero tracks and forecasts costs. Harness is a FinOps platform for cloud and AI cost management, and Vantage is one for LLM cost and usage observability. Tempo attributes usage and cost to Jira work items.